**Where Zoom apps are created, configured and published**

Creating, configuring and publishing a Zoom app all happen in one place: the Zoom App Marketplace at marketplace.zoom.us. That description comes from a guide to finding one's way around the Marketplace developer portal. The guide is `marketplace.md`, a reference file in the general skill of the Zoom plugin, which is partner-built for Claude and kept in the `anthropics/knowledge-work-plugins` repository on GitHub.